**Empty working directory: is an upload step failing?**

*Our agent starts in a self-hosted sandbox and finds none of the customer's CSV files. I assumed Anthropic copies attached files in when the session begins. Is that broken?*

Nothing is broken. In Claude Managed Agents (beta), a self-hosted sandbox is one that you launch on your own infrastructure, and Anthropic doesn't mount files into it. GitHub repositories aren't mounted either. Whatever a particular session needs on disk has to be put there by your code. With a spawn script or the SDK poller, record a pointer to the CSVs, such as an S3 path, in the session's `metadata`, read it back when you launch the sandbox, and copy the files into the working directory before any tool runs.